# Troubleshooting questions for `anthropic_beta_workspaces` and Workspace keys

These answers concern the `anthropic_beta_workspaces` data source, which lists Workspaces in the public beta Anthropic Terraform provider, and the Workspace attributes it reports.

**Why does a `user_profile_ids` filter return no Workspaces?**
The filter keeps only Workspaces that have one of the listed user profiles attached, and an empty list matches nothing. Profile IDs take the form `uprof_...`, and the list accepts 10 at most. With this filter `before_id` isn't accepted, which leaves forward paging with `after_id`.

**Why is `inference_data_privacy` not being read?**
Terraform reads it only if `betas` contains `efs-2026-10-01`. The attribute describes the destination of retained inference data and transcript copies, along with whether Anthropic's human review applies. Once it is read, `safeguards_storage` is present whether or not the organization has External Storage enabled, and every other nested attribute is populated only when its feature is enabled.

**Why did attaching a customer-managed encryption key (CMEK) fail on Claude Platform on AWS?**
That platform validates the key against the Workspace at the moment of attachment and reports a key-policy problem as an error on the same request. It validates an organization's own key against the Workspace's `compartment_id`, the identifier of its encryption compartment, so a key policy that uses the compartment condition needs that value added beforehand. Organizations that are not on Claude Platform on AWS have a separate validation value in their required key configuration.

**Which AWS KMS keys qualify on Claude Platform on AWS?**
The `external_key_id` there is the key's ARN. An organization's own key has to be single-Region and share the Workspace's Region. When it belongs to a different AWS account than the Workspace, the only way to attach it is to update an active Workspace.